**Ran the mismatch experiment on Claude Fable 5.1: new system prompt, beta header on, status 200, `input_transformations` is `[]`. So that model lets everything pass?**

Your run doesn't show that. An empty array means no thinking block failed the prefix check, so the experiment told you nothing either way. The check compares the `system`, `tools`, and messages before each thinking block with what they were when the block was produced, so it needs a block to examine.

Confirm that the conversation holds a thinking block from Claude Fable 5.1 itself, then resend it to that model with the `thinking-binding-controls-2026-08-01` beta header and `prefix_mismatch_behavior` unset. A meaningful result is either a 400 saying `bound to a different conversation` or a 200 with `thinking_mismatch_allowed` entries.